Eleven models can have long conversations summarized automatically on Amazon Bedrock (as distinct from the bedrock-runtime offering): Claude Haiku 5.5, Claude Sonnet 5 and 5.5, Claude Opus 4.7, 4.8, 5 and 5.5, Claude Mythos 5 and 5.1, and Claude Fable 5 and 5.1. Support is listed solely through the Messages API, with no Managed Agents entry, and the capability is the beta feature named threshold compaction.